`(case, rep)`, a test case paired with its repetition, is the key on which a Claude app eval runner makes resume idempotent. On restart after a crash, the runner skips exactly the keys whose rows are already written. This also rules out a duplicate-rep row, in which the score was produced by one model call and the transcript by a different one.